**Worked example: sweeping effort levels on Claude Sonnet 5.6**

A team wants the cheapest setting that still handles its task on Claude Sonnet 5.6. The effort parameter suits this test, because it lets one model trade thoroughness for token efficiency: more tokens and capability at higher levels, faster and cheaper responses at lower ones. In the Claude Messages API the level goes in `output_config.effort`, and the model's default applies if it is absent.

Claude Sonnet 5.6 accepts all five levels. This Python SDK loop begins with its default, `medium`, set explicitly:

```python
client = anthropic.Anthropic()

for level in ["medium", "low", "high", "xhigh"]:
    response = client.messages.create(
        model="claude-sonnet-5-6",
        max_tokens=4096,
        messages=[{"role": "user", "content": "Compare two ways to version a REST API"}],
        output_config={"effort": level},
    )
    print(level)
    for block in response.content:
        if block.type == "text":
            print(block.text)
```

The team examines `low` results closely, as Claude Sonnet 5.6 spends fewer tokens there but checks its work less. The loop leaves out `max` on purpose. It comes after `high` and `xhigh` have been tried, because on this model it can use far more tokens without improving anything.

The same request shape works with other effort-capable IDs, though not every one takes `xhigh`. The full set is `claude-fable-5-2`, `claude-mythos-5-2`, `claude-fable-5-1`, `claude-mythos-5-1`, `claude-fable-5`, `claude-mythos-5`, `claude-mythos-preview`, `claude-opus-5-6`, `claude-opus-5-5`, `claude-opus-5`, `claude-sonnet-5-6`, `claude-sonnet-5-5`, `claude-sonnet-5`, `claude-haiku-5-5`, `claude-opus-4-8`, `claude-opus-4-7`, `claude-opus-4-6`, `claude-sonnet-4-6` and `claude-opus-4-5-20251101`. Effort has stable status across that list.